**Decision guide: which TRES export exposes which data problem**

The analysis playbook of the `tres-report-analyzer` skill, part of the TRES Finance plugin for Claude Code, assigns Claude a checklist per report type. The checklists look for different defects, so the suspected problem points to the export worth analyzing.

**If duplicates are suspected,** two reports apply, with different definitions. In Cost Basis Inventory (`COST_BASIS_INVENTORY`), a duplicate-looking entry has the same TX Hash, the same asset and a very close timestamp. That analysis also returns the entry count, total quantity and cost, and breakdowns by Is Taxable and Is Internal Transfer. In ERP Pre-Sync (`PRE_SYNC_JOURNAL`), a duplicate journal entry is a TX Hash repeated with the same account.

**If accounts or fiat values may be missing from journal entries,** ERP Pre-Sync is again the report. Claude counts Configuration Status values (Ready, Missing Account, Missing Fiat Value and others), lists all "Missing Account" transactions and counts those without fiat values. It also lists debit and credit totals per account from the Chart of Accounts Summary tab and verifies that the books balance.

**If prices look wrong,** choose Asset Fiat Values (`DAILY_ASSET_PRICING`). Its checklist lists assets with Price Source "manual", the largest max-versus-min swings in the 24-hour period, missing hours, and differences between platforms, where prices for one asset should be similar. The date covered and the count of priced assets are reported too.

**If transactions are unclassified or activity seems abnormal,** choose Transaction Ledger (`BASIC_RAW_TRANSACTIONS`). Claude counts and lists unclassified transactions and examines daily or weekly volume for unusual spikes, alongside the count, date range, classification breakdown, top 5 by fiat value and internal versus external totals.